**Q: Threat-modeling workload authorization grants on self-hosted Claude Managed Agents. Apart from the agent itself, which parties end up benefiting from its token?**

Count at least two more. The first is anyone who can start a session of that agent or send messages to one, since they use the agent's access through the session. The second is each MCP server that receives a token. It can use the token or pass it on, and it can write the token into a tool result, which then joins the session history.

For that reason, list only MCP servers run by an operator you trust. Add the signing key to your model as well, because whoever holds it can sign as any agent. Grants are in beta.